**Multi-turn tool use with Claude on Google Cloud's Vertex AI**

Multi-turn tool use is the conversation pattern that appears when an application gives Claude several tools and one question needs more than one of them. A tool is a function on the developer's server that Claude can ask to have run. Claude may request one tool, receive its result, and then request another, so several tool requests can come before the final answer. An application built on Claude with Vertex AI has to handle these repeated rounds automatically.